One entry with a dated `type` and no `name` is enough to give Claude a whole set of computer or browser tools in a Claude API request. The date pins the membership, so additional members appear only when a newer dated `type` is released. Names, descriptions and input schemas come from Anthropic, and execution of each call falls to your application. This arrangement, used by `computer_toolset_20260801` and `browser_toolset_20260801`, is called a client toolset.